**Q: `uv run client.py` prints a usage line and exits. What arguments does the Python MCP tutorial client want?**

It needs the command that starts your Model Context Protocol (MCP) server, plus any arguments for that command. The form is `uv run client.py <server_command> [args...]`. With nothing after the script name, `main()` prints the usage message to stderr and exits with status 1:

```python
if len(sys.argv) < 2:
    print("Usage: uv run client.py <server_command> [args...]", file=sys.stderr)
    sys.exit(1)
```

Otherwise everything after `client.py` is handed to the connection method:

```python
await client.connect_to_server(sys.argv[1:])
```

Any command that starts a stdio server (one that communicates over standard input and output) is accepted, and the client launches it as a subprocess. The tutorial requires Python 3.11 or higher and Python MCP SDK 2.4.0 or higher.